A data analyst has just downloaded a repository of examples and is searching its top folder for an installer or a setup script. She finds nothing to run and suspects that she missed a step.

She missed nothing. In anthropics/claude-code-playground, the Anthropic DevRel team's GitHub collection of Claude Code setups, skills and demos, nothing is installed or configured at the repository root. Each entry is self-contained, so the instructions sit with the entry itself.

The procedure has two steps. First, she opens the folder of the entry that interests her, for example one hook's folder under `claude-code/hooks/`. Second, she follows the "Run it" section of the README in that folder. Trying another entry means repeating the same two steps in that entry's folder.